**File transfers with connectors in Claude Code**

File transfers is what an owner turns on for Team and Enterprise plans before Claude Code can exchange files with connectors. Version 2.1.354 added both directions. Local files can be sent to connectors that support it, and Claude asks before the first file to each connector. Files that connectors offer can be saved in `connector-downloads` under `~/.claude/projects`. Both features work in the terminal, VS Code and the desktop app, but not with `-p`.